Sanjay's profit forecast for a chip designer was almost exactly right, yet his per-share figure missed. He had carried over last year's number of shares without checking it.

The `model-update` skill in Anthropic's `anthropics/financial-services` repository warns about this in its notes for updating a financial model: "Share count matters — dilution from stock comp, converts, or buybacks can materially affect EPS".

EPS, or earnings per share, divides profit by the share count, so the result moves when the count does. Stock comp is compensation paid in shares, converts are securities that can turn into shares, and buybacks are a company's repurchases of its own stock. The skill also lists share count, with buybacks and dilution, among the items Claude updates when plugging in new data. For Sanjay, that update covers the figure he left stale.